A faxed authorization form shows the ordering doctor's ten-digit identifier clearly, but the specialty and office address are smudged. The reviewer can fill those gaps with `npi_lookup_provider`, a tool of the NPI MCP connector. It appears in the Healthcare MCP Tool Reference of the Prior Authorization Review Skill, a Claude Code skill in Anthropic's `anthropics/healthcare` GitHub repository.

The tool looks up one specific provider by their 10-digit NPI number, the number that identifies a provider. It returns demographics, addresses, specialties and identifiers, which include both items the reviewer could not read. The lookup depends on having the number in hand. When only a name, location, specialty or organization is known, the connector's `npi_search_providers` tool searches on those instead.